**Checking a memory store from the terminal**

With an API key in `ANTHROPIC_API_KEY` and a store ID (format `memstore_...`) in `MEMORY_STORE_ID`, one curl command prints the first page of a memory store's contents:

```bash
curl https://api.anthropic.com/v1/memory_stores/$MEMORY_STORE_ID/memories \
    -H 'anthropic-version: 2026-10-21' \
    -H 'anthropic-beta: agent-memory-2026-07-22' \
    -H "Authorization: Bearer $ANTHROPIC_API_KEY"
```

The key is sent in the `Authorization` header, and the `anthropic-beta` header names the beta. This GET request is the Claude API's List Memories operation.